**Q: I'm new to building a Zoom meeting client in Electron. Is it one of those setups where I can just keep my dependencies on the latest versions and not worry?**

No. The partner-built Zoom plugin in the GitHub repository anthropics/knowledge-work-plugins has a Meeting SDK skill for Electron, and its Version Drift troubleshooting page warns against exactly this assumption. Its wording is that "Electron SDK integrations are sensitive to dependency drift." Dependency drift means the versions of the pieces your app relies on move away from the combination you tested. For a Zoom Meeting SDK app running on Electron, the plugin's page therefore treats version changes as something to control deliberately, with pinned versions, rebuilds and regression tests, and not as routine updates you can apply without checking.